With an empty peer template open, a new hire on an equity research desk is unsure where to get the numbers and which calculation to write first. In the data-gathering step of its workflow, the comps-analysis skill in Anthropic's financial-services repository says to pull from S&P Kensho MCP, FactSet MCP or Daloopa MCP if they are available; these are MCP data connectors. Otherwise it turns to Bloomberg or SEC filings. Raw numbers go in as blue inputs, and sources are documented in the notes section. The formula step then starts with simple ratios such as margins, progresses to multiples such as EV/Revenue, and adds cross-checks, for example asking whether the margins make sense. The new hire follows that sequence from data to margins to multiples.